BM25 (Best Match 25), a lexical search algorithm used in RAG (retrieval-augmented generation) pipelines, handles a query in four steps, as described in the Claude Academy course "Claude with Amazon Bedrock":

1. It tokenizes the query, breaking the user's question into individual terms.
2. It counts term frequency, checking how often each term appears across all documents.
3. It weights terms by rarity, giving less frequent terms higher importance scores.
4. It scores documents, finding the text chunks that contain more instances of the higher-weighted terms.